Before wiring Claude into her team's chat bot for quick script repairs, a data scientist wanted a tiny trial: one broken script that lists prime numbers, and one call that lets Claude go and look at it.

The Messages API does this once the text editor tool is in the request. With Anthropic's Python SDK and `claude-opus-5-6`:

```python
client = anthropic.Anthropic()

response = client.messages.create(
    model="claude-opus-5-6",
    max_tokens=1024,
    tools=[
        {
            "type": "text_editor_20250728",
            "name": "str_replace_based_edit_tool",
            "max_characters": 10000,
        }
    ],
    messages=[
        {
            "role": "user",
            "content": "There's a syntax error in my primes.py file. Can you help me fix it?",
        }
    ],
)

print(response)
```

`type` picks the tool version and `name` identifies the tool. `max_characters` is optional, governs truncation of large files, and needs `text_editor_20250728` or later. Because the tool is client-side, her program still has to run whatever file command the response contains and return the result.